Two avoidable problems can appear in a self-hosted Claude Managed Agents session that has a Git repository. The agent may try a branch it isn't allowed to push to, since the server names the permitted branches only once a push has been refused. It may also work on outdated code, as the clone isn't refreshed by the server. Both are addressed in the prompt, by naming the branch to push to and asking the agent to fetch newer commits.